Kwame runs two pages for a public library system whose meetings use the government edition of Zoom. One page shows a full-screen meeting, the other a small embedded one. He wants to set the addresses in code and needs the exact values.

The zoom-meeting-sdk-web skill (partner-built Zoom plugin, anthropics/knowledge-work-plugins) lists the Zoom for Government (ZFG) endpoints for both options of the Zoom Meeting SDK for Web. Both use the same `webEndpoint`, but they set the library location differently.

Client View, the full-page option, calls `setZoomJSLib` and then passes the endpoint to `ZoomMtg.init`:

```javascript
ZoomMtg.setZoomJSLib('https://source.zoomgov.com/{VERSION}/lib', '/av');
ZoomMtg.init({
  webEndpoint: 'www.zoomgov.com',
  ...
});
```

Component View, the embeddable option, passes both values to `client.init`, where `assetPath` is the custom path for AV libraries:

```javascript
await client.init({
  webEndpoint: 'www.zoomgov.com',
  assetPath: 'https://source.zoomgov.com/{VERSION}/lib/av',
  ...
});
```